To avoid calling APIs that are unavailable, a Zoom App can ask the Zoom Apps SDK what it supports early in startup. With `zoomSdk` imported from `@zoom/appssdk`, the app awaits a configuration call that lists the capabilities it wants:

```javascript
const config = await zoomSdk.config({
  capabilities: [
    'getSupportedJsApis',
    'getRunningContext',
    'authorize',
    'openUrl',
    'shareApp',
  ],
});
```

It then logs `config.runningContext` and `config.supportedApis`, and prints a warning when `authorize` is absent from the supported list. The Zoom plugin's Zoom Apps SDK preflight runbook wraps this logic in a function named `probeSdk()` and calls it the Capability Probe Snippet.